Working out a GKE Standard cluster's DNS setup starts in the Google Cloud console, where the cluster's page has a **DNS provider** field. If the provider is kube-dns, run `kubectl -n kube-system get pods` and look for `node-local-dns` pods, which mean NodeLocal DNSCache is active. In that case, print the upstream service's address:

```bash
kubectl -n kube-system get svc kube-dns-upstream -o jsonpath='{.spec.clusterIP}'
```

The `cma-sandboxes` Helm chart, which runs Claude Managed Agents (beta) sandboxes, expects that address as `kubeDnsUpstreamIP`.